Shipping and learning faster is the reason to keep a spec's must-have list short, according to Anthropic's product-management plugin. Each item rated P0, the tier for requirements a feature cannot launch without, should face the challenge "Would we really not ship without this?" The warning behind that challenge reads "If everything is P0, nothing is P0." This advice to be ruthless appears among the categorization tips of the plugin's write-spec skill.